A sales assistant reaches a customer database through the MCP connector and also runs its own slow report jobs as async tools. In the logs, the developer spots a response where Claude called the database but no answer appears.

The Claude Messages API can return a `server_tool_use` or `mcp_tool_use` block without a result. To detect one, check whether any later block in that response has the block's `id` as its `tool_use_id`. If none does, the API runs the call when the next request is sent.

What that request holds depends on `stop_reason`. For `pause_turn`, send the response back with no `user` message after it. For `tool_use`, answer the `tool_use` blocks in one `user` message and don't hold a wait call. For another value, such as `max_tokens`, leave the response out of `messages`.